Zero data retention eligibility with restrictions for Covered Models, and no HIPAA eligibility: these are the data handling terms for letting Claude read and act on webpages in a browser that your application runs. Which requests do they describe? The list of applicable endpoints for the browser use tool has a single item, which is `/v1/messages` with the `browser` toolset.